Losing `/workspace` files that you still need is a risk after any restore of a self-hosted Claude Managed Agents database backup, and on releases 0.17.x or earlier. A rollback that starts as a redeploy of the old release may finish as a restore, so both methods guard against the loss in the same way. They switch off idle cleanup, which deletes a session's `/workspace` files when the session has been idle for a set period.